**Working out what an earlier scan covered**

Looking at an older Claude Security plugin report from Claude Code, you may need to know which commit it examined, what scan effort (depth level) it used, whether uncommitted changes were in the tree, and how thorough its verification was. One file in the results directory answers all of these questions: the revision stamp, named `CLAUDE-SECURITY-REVISION-<commit>.json`. Seeing `UNVERSIONED` instead of a commit means the scan ran outside version control.